**Q: Does Claude Code have language server plugins for C++, C# and Swift? For Swift I tried looking for a `swift-lsp` executable and found nothing.**

All three languages have a code intelligence plugin, which is the Claude Code plugin type that connects to a language server. For Swift, `swift-lsp` is the plugin's name, and the binary it needs is called `sourcekit-lsp`, which is included with the Swift toolchain.

C and C++ share the `clangd-lsp` plugin, which uses the `clangd` binary. For C#, the plugin is `csharp-lsp`, and its binary is `csharp-ls`, a .NET tool.

Put the binary on the `PATH` of the shell you launch `claude` from, then install the plugin. The plugins work in terminal sessions, while cloud sessions don't start plugin language servers.